The CAISey rules in Anthropic's Claude for Financial Advisors plugin say that a later answer in a thread keeps the thread's household. CAISey is CAIS's assistant, and a later answer is any that follows the opening one. If such an answer names a household, it must be the same household. If it names another, Claude returns the status `IDENTITY MISMATCH` and asks nothing more.